Suppose an agent meant only to update dependencies is removing files and pushing to branches it shouldn't touch, with several sessions still active. The first need is to halt it immediately and investigate afterward. On a self-hosted Claude Managed Agents server, the feature for this is the agent pause, which interrupts running sessions and turns away new work until the agent is unpaused. If a sandbox has been compromised, pausing won't stop it, and stopping the sandbox yourself may also be necessary.